Before a Claude app can be evaluated, its owner has choices to make. Someone must say which guardrails matter, what counts as a "good" output, where the example inputs will come from and which type of grader will score the results. Claude does not pose these as open prose questions during `/claude-api build-eval`, the `claude-api` skill's eval-building interview. Where the tool is available, it presents them as concrete options with `AskUserQuestion`.